**Q: Our `anthropic_telemetry_destination` showed a new `updated_at` after we sent the same header value it already had. That's expected behavior, correct?**

Correct. For this resource in the Anthropic Terraform provider, any update that sets a header value changes `updated_at`, even when the value is identical to the previous one.

In general, the read-only `updated_at` attribute records the time of the last change to the destination's configuration or state. Two kinds of event leave it alone. Changes to `delivery_health`, the record of recent delivery results, don't move it. Adding or removing a single workspace on the destination's list doesn't move it either. An update that changes the workspace list, on the other hand, does change `updated_at`.